**Two ways to miss or overpay for the cheapest Claude configuration**

Choosing a Claude model at default effort first and adjusting effort afterward leaves a blind spot: a stronger model run at lower effort, frequently the cheapest option, stays invisible. Testing every model and effort combination removes the blind spot at the price of running each cell, and most cells sit in the costly corner. The better approach in a cost-reduction search views model × effort as a single surface and explores it with a staircase walk.